**I've got a call tomorrow with someone I haven't spoken to in months. Can Bondery in Claude remind me what I know about them?**

That job belongs to the catch-up skill in the Bondery plugin, a personal relationship manager listed in the Claude marketplace. It briefs you on one person before a meeting, a call or a catch-up. To build the briefing, it reads six kinds of information about that person: their identity, recent interactions, important dates, relationships, groups and tags. The skill is read only, so running it before your call does not change anything stored in Bondery.